**Decision guide: should an MCP server send `WWW-Authenticate` under SEP-985?**

This guide covers the design accepted in SEP-985, the Model Context Protocol (MCP) proposal created on 2025-07-16 that aligned OAuth 2.0 Protected Resource Metadata handling with RFC 9728. The SEP is Final and serves as a historical record, so check the current MCP specification and its changelog before treating any rule here as binding.

When an MCP server answers an unauthenticated request with 401 Unauthorized, the client has to locate the server's protected resource metadata, which names the authorization server. The `WWW-Authenticate` response header can carry that location in its `resource_metadata` parameter.

**If your server can emit the header, emit it.** SEP-985 retained the header, which the MCP spec already included, and still encouraged servers to send it. It gave two reasons: the header reduces client complexity, and it enables future extensibility. One example is incremental authorization, where a tool request needs additional scopes and a `WWW-Authenticate` challenge indicates which ones.

**If emitting the header is infeasible, you may omit it.** SEP-985 did not require the header in that case. A typical setting is a large multi-tenant deployment whose centralized authentication service is separate from the backend resource servers, which makes injecting the header non-trivial.

**If you omit it, clients depend on the well-known path.** A client that receives no header, or a header lacking `resource_metadata`, falls back to `GET /.well-known/oauth-protected-resource`. When no metadata is found there either, the client aborts or uses pre-configured values. Clients that already supported probing for metadata in this way gained improved interoperability from the change.